A freelance developer built a client a small tool that sends a day's customer emails to Claude all at once for tagging. Whenever the submission returns status 403, the tool prints "check your credentials". One morning the client sees that message, pastes the credentials in again, and gets the same result.

The tool calls the Message Batches API, which processes multiple Messages API requests at once through `POST /v1/messages/batches`. This endpoint has its own error with HTTP status 403, `linked_billing_required`. The code appears in the response body as the value of `error.details.error_code`.

The developer should read that field on any 403 and show `linked_billing_required` to the client when it is present, instead of one fixed message. A default branch is still needed, because batch creation can also return the Claude API's general HTTP errors.